**Short question:** "Claude Managed Agents, several agents, tools on `auto`. Where do I write down what I want done so the permission check counts it?"

**Expert reply:** On the primary thread, in one of two places: the text of a `user.message` event, or the description inside a `user.define_outcome` event. Under `auto`, the server decides whether a tool call may proceed, and those two are the only inputs it treats as your intent in a multiagent session (a beta feature). That does not make them the only text that matters. The server can read other content in the session as well, and that content can sway a decision, including toward letting a call through. It simply isn't counted as coming from you.